`anthropic.FileUploadParams`, the struct that describes a Files API upload in the Claude API Go SDK, includes `ExpiresInSeconds` for limiting how long the file lasts. The field holds a whole number of seconds, no lower than 3,600 (1 hour) and no higher than 7,776,000 (90 days). Counting begins at the upload, and the value is fixed from then on. Treat it as an expiry only, because it is not a guaranteed-deletion control.

```go
params := anthropic.FileUploadParams{
    File:             anthropic.File(report, "report.pdf", "application/pdf"),
    ExpiresInSeconds: anthropic.Int(3600),
}
```

Here `report` is an open file, and 3,600 is the shortest lifetime allowed.